**Q: I'm planning an agent and would rather not build lots of plumbing myself. What did Anthropic say its May 2025 API features would let me do, and with which models?**

In its May 22, 2025 announcement, Anthropic paired four beta features with Claude Opus 4 and Sonnet 4: the code execution tool, the MCP connector (for Model Context Protocol servers), the Files API and extended prompt caching. Anthropic said that together they let developers build agents that execute code for advanced data analysis, connect to external systems through MCP servers, store and access files across sessions, and maintain context for up to 60 minutes with caching. According to Anthropic, developers could do all of this without building custom infrastructure.